AWS hands over an identity token without complaint, yet Anthropic turns it down. That is the situation for a heating-repair company whose dispatch-note summarizer runs on Lambda, and the response body names no cause.

The failing step is the Workload Identity Federation (WIF) exchange, which trades an AWS STS token for Claude API access. Its `401` `authentication_error` response, with the message `Authentication failed`, is opaque. The deny reason appears on the Claude Console's authentication history page at `https://platform.claude.com/keys/workload-identity?tab=history`.

On the AWS side, the most common cause is an `iss` mismatch. The account's STS issuer URL, of the form `https://<uuid>.tokens.sts.global.api.aws`, must exactly equal the `issuer_url` registered as the federation issuer. The developer can compare the two after printing the account's value:

```bash
python3 -c "import boto3; print(boto3.client('iam').get_outbound_web_identity_federation_info())"
```